To make the Messages API endpoint for Claude in Amazon Bedrock refuse long-term bearer tokens (Amazon Bedrock API keys), an administrator writes a Deny statement with three parts. `Resource` is `*`. The condition is a `StringEquals` match on the value `LONG_TERM`. The IAM names carry the endpoint's own prefix: the condition key is `bedrock-mantle:bearerTokenType`, and the denied action is `bedrock-mantle:CallWithBearerToken`. This covers `bedrock-mantle`, so the policy holds a second statement for `bedrock-runtime`. Creating long-term tokens stays outside its reach.